Starting a Claude Cowork task from a phone and pointing it at your own computer takes an awake machine with Claude Desktop open. On a Team or Enterprise plan, your organization must also have enabled Computer access, a setting also known as Remote control. With those conditions met, select the computer under "Devices" as you start the task in Claude Mobile. Claude requests permission before using a folder. Organizations with the HIPAA configuration applied can't use Cowork in the cloud, which this belongs to.